One caveat separates the two eligibility statuses that apply when a developer changes Claude's system instructions midway through a Messages API conversation. Restrictions on Covered Models limit the zero data retention (ZDR) eligibility, so that status should not be read as unconditional. HIPAA eligibility is listed without such a note. Both statuses belong to mid-conversation system messages, the feature on supported models where a message with `role: "system"` is placed inside the `messages` array of a `/v1/messages` request.